`SESSION_ID` and `ENVIRONMENT_ID` are placeholders in the `policy.yaml` of the NVIDIA OpenShell quickstart for Claude Managed Agents. The script `on-work.sh`, which runs the worker for each claimed session, fills them in per session, and they should be left in the file. Replacing them with a wildcard is unsafe because OpenShell matches a request's method and path, not its credentials. A wildcard would open the same API routes on any other session for which the sandbox held a credential.